An infrastructure team leaves agent sessions open in a shared console, and Ravi, who administers it, can't tell a quiet session that has finished from one that is stuck waiting for someone to approve a command.

The TypeScript Agent SDK separates these cases in the `state` field of the `session_state_changed` message (`SDKSessionStateChangedMessage`), which a host receives after setting `CLAUDE_CODE_EMIT_SESSION_STATE_EVENTS=1`. The value `running` means the session is working. The value `idle` means Claude Code is waiting for the next prompt. The value `requires_action` means the session is blocked until the host answers a request that the session sent it, such as a permission prompt. Ravi highlights that third state, remembering that the same state can be reported repeatedly.

```typescript
const labels = {
  running: "Working",
  idle: "Ready for a prompt",
  requires_action: "Needs an answer",
};

if (message.type === "system" && message.subtype === "session_state_changed") {
  console.log(labels[message.state]);
}
```